Writing an internal FAQ, a finance systems lead drafts the sentence "file names never appear in the activity data Claude's Office add-in sends." She wants to check it before publishing.

The sentence is too strong for Claude for M365. Before sending a usage event to Anthropic's server at `pivot.claude.ai`, the add-in removes the fields known to carry file names, file paths, error text, and the names of connectors and their tools. The filter matches field names, so it does not remove such text from a field it does not name. In addition, events that load an Excel workbook or a PowerPoint presentation carry an unsalted hash of the file's path or address.

An accurate FAQ entry says that known fields are removed, that text in other fields is not filtered, and that workbook and presentation load events include this hash.